**Top-level fields in a Get Workspace response**

The example response of Get Workspace, the beta Claude API endpoint at `GET /v1/organizations/workspaces/{workspace_id}`, is a JSON object with twelve top-level fields: `id`, `archived_at`, `compartment_id`, `created_at`, `data_residency`, `display_color`, `external_key_id`, `name`, `tags`, `type`, `user_profile_id` and `inference_data_privacy`. In that example, `data_residency`, `tags` and `inference_data_privacy` are nested objects, and the remaining nine fields are strings.